**I'm new to the Claude API and keep seeing "user profile." Does that always mean one individual person?**

No, a profile can also stand for a company. In the Claude API, a `UserProfile` object is a record of an entity that a platform serves through the API. Two examples of such entities are an end-user of the platform's product and a company that the platform resells Claude access to.

If you run an app built on Claude, a profile might represent one of the people using your app. If you resell Claude access, a profile might represent one of your business customers. The example profile returned by `GET /v1/user_profiles/{user_profile_id}` has `entity_type` set to `"business"` within its `external_user_details`.